"Validation passed" may be the entire token cost of checking a form, or a specific error message may take its place. Claude receives that output after running a script like `validate_form.py` through bash, and the code inside the script stays out of the context window throughout. Generating equivalent code in the middle of the task would be far less efficient. This saving comes from bundling executable scripts in an Agent Skill, the directory-based way to package expertise for Claude on Claude Platform.